A newly elected treasurer at a community theater is browsing the Claude marketplace and comes across an entry whose tagline reads "Manage your fundraising." He has never heard the company's name, and before raising it with the rest of the board he wants to know what kind of product stands behind it and who uses it.

The entry is Givebutter's. According to its Claude marketplace listing, Givebutter is a fundraising and donor management platform trusted by tens of thousands of nonprofits. That description is the listing's own claim, so the treasurer can report it to the board in those terms. It also explains what the app is for: Givebutter is the platform, and the app connects a Givebutter account to Claude so that a team can work with the fundraising data held there.